**Q: Hi, our team is adding an AI feature and I'd like to know what usually gets caught. What are the common AI findings in the product-legal launch review?**

Anthropic's Product Counsel plugin (`product-legal`, in anthropics/claude-for-legal) has a default checklist, the Eight-Category Launch Review Framework, and its eighth category, AI governance, lists three common findings. A use case may be missing from the AI registry. A vendor's AI terms may permit training on inputs. And a product may make automated decisions without a human-in-the-loop design where one may be required. The framework says AI-specific rules are evolving and vary substantially by region and sector, so the regimes for the affected users' jurisdictions and the use case type are to be researched.